**Reading every credential of a Claude Tag Bundle across pages**

A Claude Tag Bundle may hold more credentials than one response page returns. To walk the whole list with the Claude API's beta List Bundle Credentials endpoint (`GET /v1/organizations/claude_tag/bundles/{bundle_id}/credentials`), make a first request with no cursor, then look at `next_page` in the response. A string there is an opaque cursor for the following page, and null marks the end. Each follow-up request sends that cursor in the query parameter named `page`.